**`request_counts` and `results_url` in the Cancel a Message Batch response**

`request_counts` and `results_url` are two fields in the example response of the Claude API's beta Cancel a Message Batch endpoint. The first is an object with five counts: `canceled`, `errored`, `expired`, `processing` and `succeeded`. The second is a URL of the form `https://api.anthropic.com/v1/messages/batches/{message_batch_id}/results`, built around the batch's ID.

```json
"request_counts": {
  "canceled": 10,
  "errored": 30,
  "expired": 10,
  "processing": 100,
  "succeeded": 50
},
"results_url": "https://api.anthropic.com/v1/messages/batches/msgbatch_013Zva2CMHLNnXjNJJKqJ2EF/results"
```